The system message event (`BetaManagedAgentsSystemMessageEventParams`) of Claude Managed Agents, a beta of the Claude API, adds privileged context to a session. The context applies to the turn it accompanies and to all subsequent turns. It is appended to the session's system context as a `role: "system"` turn and does not replace the top-level system prompt. Only models that accept mid-conversation system messages support it.